How much instruction does a fact-gathering agent need before it will ask a smarter model for direction? A gardening magazine's developer, whose agent compiles findings on soil amendments, has drafted two pages of rules about when to escalate.

Most of that draft is probably unnecessary. The Claude API's advisor tool (beta, header `advisor-tool-2026-03-01`) lets a lower-cost executor model consult a stronger advisor model during generation, and it arrives with a built-in description. That description nudges the executor to call the advisor near the start of a complex task and again when it hits difficulty. For research tasks, additional prompting typically isn't needed, so adding the definition to the Messages API `tools` list is usually enough. In Python:

```python
tools = [
    {
        "type": "advisor_20260301",
        "name": "advisor",
        "model": "claude-opus-5-6",
    }
]
```

Coding tasks differ. There the executor tends to under-call the advisor unless the system prompt steers it.